Channel setup under Claude Tag read-only mode is refused when a person attempts it in claude.ai's administrative settings. Setup as a side effect remains possible through three allowed actions: using Claude in the channel for the first time, saving an allowed setting on the channel, and adding Claude to the channel in Slack, unless Claude is off there (a Slack Connect channel, shared with another organization, can be an exception). A channel set up this way appears in the channel list of the Claude Tag API, which is a beta for Claude Enterprise organizations only.